# Two pollers compared: Safety Cases and Safety Notices

Anthropic's Safety Cases API, in beta under the Compliance API, has two lists to poll. Safety Cases are the cases that your team investigates and responds to. Safety Notices are Anthropic's messages about those cases or about your organization. The two jobs look alike but track different timestamps.

| | Safety Cases | Safety Notices |
| --- | --- | --- |
| List path | `/v1/compliance/review/cases` | `/v1/compliance/review/notices` |
| Does the object change? | Yes | Never |
| Time filter | `updated_at[gte]` | `created_at[gte]` |
| Value to store | Largest `updated_at` read | Largest `created_at` read |
| Ordering | `order_by` set to `updated_at`, `order` set to `asc` | `order=asc`, with no `order_by` |
| Match on | `id` | `id` |

## Why the timestamps differ

A Safety Case has a life after it opens: it can close or get a Safety Notice. Sending the stored `updated_at` returns those that opened, closed, or got a notice since that moment. Filtering Safety Cases on `created_at` would miss the later changes and could miss a new one too. The very first run has nothing stored, so it leaves `updated_at[gte]` out. Run this job regularly, so that the team sees new Safety Cases soon enough to respond promptly.

A Safety Notice is fixed once created and has no `updated_at`, which leaves `created_at` as the value to track.

## What the jobs share

Both must tolerate repeats. Notice results can repeat, and the Safety Case list includes items slightly older than the time sent, along with items returning after a change. Matching on `id` handles both. Each job also reads every page, passing `next_page` as `page` until it's `null`.